**Reading just the text of a Word file, tracked changes included**

If the goal is only to read what a .docx file says, unpacking its XML is unnecessary. A conversion to markdown keeps the document's structure and can display tracked changes, with a `--track-changes` flag set to `accept`, `reject` or `all`. The converter is pandoc, and Anthropic's docx skill, part of the resume-generator demo in claude-agent-sdk-demos, gives Claude this command for the job:

```bash
pandoc --track-changes=all path-to-file.docx -o output.md
```